**Design note: one skill version lookup for Google Cloud and Microsoft Foundry**

Our shell tool must retrieve a given version of a skill on two platforms. It uses the Get Skill Version endpoint, `GET /v1/skills/{skill_id}/versions/{version}`, and varies only the URL prefix and the credential.

*Google Cloud (Anthropic managed).* The project and workspace are part of the URL, ahead of an `invoke` segment. The bearer token comes from gcloud at call time:

```bash
curl https://claude.googleapis.com/v1/projects/$ANTHROPIC_GOOGLE_CLOUD_PROJECT/locations/global/workspaces/$ANTHROPIC_GOOGLE_CLOUD_WORKSPACE_ID/invoke/v1/skills/$SKILL_ID/versions/$VERSION \
    -H 'anthropic-version: 2026-10-21' \
    -H "Authorization: Bearer $(gcloud auth application-default print-access-token)"
```

*Microsoft Foundry.* The Foundry resource name forms the start of the host, the path begins with `/anthropic`, and the credential travels in an `api-key` header rather than `Authorization`:

```bash
curl https://$ANTHROPIC_FOUNDRY_RESOURCE.services.ai.azure.com/anthropic/v1/skills/$SKILL_ID/versions/$VERSION \
    -H 'anthropic-version: 2026-10-21' \
    -H "api-key: $ANTHROPIC_FOUNDRY_API_KEY"
```

*Storing skill IDs.* The `skill_id` path parameter is a string that uniquely identifies the skill. An example value is "skill_01JAbcdefghijklmnopqrstuvw", but the format and length of IDs may change over time. The tool therefore stores the ID as an opaque string, with no pattern check and no fixed-width field.

*Reading the response.* The endpoint returns a `SkillVersion` object. Its example 200 body includes `id`, `name`, `description`, `skill_id`, a `created_at` timestamp such as "2024-10-30T23:58:27.427722Z", and `type` with the value "skill_version". The tool prints `name`, `id` and `created_at`, so that an operator can see which version came back.